**Managed Agents permission defaults on Amazon Bedrock**

*We're moving from the Claude API to Bedrock. Our agent toolset has no policy set, so it still runs everything unchecked, correct?*

Not on Amazon Bedrock. In Claude Managed Agents, which is in beta on Bedrock, an agent toolset or MCP toolset that a request sends with no permission policy gets `auto`. Where `auto` isn't available, it gets `always_ask`. Under `auto`, the server determines whether to allow a tool call, deny it, or ask you, and under `always_ask` each call waits for your approval. The behavior you remember comes from the Claude API, where the agent toolset defaults to `always_allow` (no check) and MCP toolsets default to `always_ask`. Expect that some unconfigured calls on Bedrock may be denied or paused.